**`--add-dir` and `/add-dir` in Claude Code**

`--add-dir` is a Claude Code command-line flag that gives Claude access and permissions to additional folders. The slash command `/add-dir` is the alternative form of the same capability. Both are intended for multi-repo work, where a task spans more than one repository. Folders that should always be included can go in the `"additionalDirectories"` setting of a team's `settings.json`.